Getting an edited Claude Opus 5.6 conversation past the prefix check by discarding thinking blocks has two costs. The request goes through minus the reasoning those blocks held, and output tokens can rise. For the second reason, the approach serves as a temporary measure while edits to earlier turns are replaced with append-only patterns. The value that enables it is `"drop_block"` for `prefix_mismatch_behavior` in `thinking.block_binding`, sent with the `thinking-binding-controls-2026-08-01` beta header.